**Worked example: a club tournament with Tournament Bracket Maker**

Suppose a club organizer has 12 players signed up for a table tennis cup and wants a sheet for the wall.

**Finding the tool.** The organizer looks in the Claude marketplace on claude.com and finds the plugin Tournament Bracket Maker. Its listing shows what comes with it: a component called `tournament-bracket-maker`, and Pagespool for Graphviz, which connects to `api.pagespool.com`.

**Checking the fit.** According to its description, `tournament-bracket-maker` is meant for people who run a tournament, cup, playoff or game night and who want the bracket, the knockout or elimination draw, or a plan of who plays whom. It names a range of 2 to 64 teams or players, in any sport. A cup with 12 players falls within that.

**Providing the input.** The organizer gives Claude the 12 players. What comes back is a tournament bracket to print.

**Deciding how much to fill in.** Twelve players do not fill a 16-place elimination draw, so four of them need a bye, meaning that they pass the first round without playing. Byes are among the details that the plugin's brackets can include, along with times and courts. The alternative is an empty bracket that the organizer fills in by hand.

**Later in the day.** If a fresh sheet is needed after some matches have been played, a bracket from the plugin can also show the results so far.